**Q: Surely Claude Desktop asks the provider how large the model's context window is? We route everything through our LLM gateway, and I assumed detection was automatic.**

It doesn't work that way through a gateway. A Claude Desktop session can't read the model's real context window from the provider, so it assumes one. Two inputs decide the assumption: the model ID, and the entry that the user picked in the model picker, such as the standard entry or the **1M context window** entry.

The assumed window can therefore differ from what your provider serves. If the gateway or the provider accepts less than the assumed window, requests past that limit fail. On a model ID that the session doesn't recognize, it compacts (summarizes the conversation) near 200K tokens even when the provider accepts more.